To look at how a Word document appears on the page, Claude needs pictures of it, and the route runs through PDF. One command converts the .docx, and another writes a JPEG per page, with names like `page-1.jpg` and `page-2.jpg`:

```bash
soffice --headless --convert-to pdf document.docx
pdftoppm -jpeg -r 150 document.pdf page
```

Both commands come from the docx skill's instructions for visual analysis, in the resume-generator demo of the anthropics/claude-agent-sdk-demos repository.